**`ai-integration.md` in the Zoom plugin's RTMS skill**

`skills/rtms/examples/ai-integration.md`, titled AI Integration Patterns, is an example file in the partner-built Zoom plugin in anthropics/knowledge-work-plugins. It includes JavaScript examples built on `@zoom/rtms` for real-time sentiment analysis, audio recording with gap filling and multi-format transcript output. Each one follows the same skeleton: the `rtms.onWebhookEvent` handler ignores everything except three start events, creates a client, registers callbacks for audio or transcript data, and joins last.

```javascript
import rtms from "@zoom/rtms";

const RTMS_EVENTS = ["meeting.rtms_started", "webinar.rtms_started", "session.rtms_started"];

rtms.onWebhookEvent(({ event, payload }) => {
  if (!RTMS_EVENTS.includes(event)) return;

  const client = new rtms.Client();
  // register callbacks here
  client.join(payload);
});
```